**From risk technology to a digital risk analyst: Millennium and Claude in sequence**

**Over decades: technology in risk measurement.** Anthropic's article on Millennium's digital risk analyst places the project in a long history. Investment firms, it says, have spent decades using technology to measure risk better, shifting from traditional assessments toward more complex real-time scenario analysis.

**Early adoption at Millennium.** Millennium, which Anthropic describes as one of the world's largest alternative investment management firms, was an early adopter of both Claude and Claude Code.

**By August 2026: broad use across the firm.** Claude and Claude Code were in wide use at Millennium, reaching trading desks, engineering and core business functions. Employees used Claude Code to write software, build products and improve workflows, and that use extended across many of the firm's 340+ investment teams.

**August 6, 2026: the co-development announcement.** Anthropic announced that it and Millennium were co-developing a digital risk analyst built with Claude. The tool combines Millennium's proprietary data with Claude and is designed for critical risk workflows. Where Claude Code had supported software and product work, this project extends Millennium's use of Claude to its risk managers, helping them speed up and deepen their analysis of risk positions.